Two models are being compared side by side for a property-tax appeal drafting tool: Claude Fable 5 and Claude Opus 5.6, both on the Claude API. The test script sends identical prompts and changes only the model name, so the developer assumes that every other setting is equal.

One setting is not. The effort parameter, which steers how much a model thinks under adaptive thinking, has a default that depends on the model:

| Model | Default effort on the Claude API |
| :-- | :-- |
| Claude Fable 5, Claude Fable 5.2 | `high` |
| Claude Opus 5.6, Claude Sonnet 5.6, Claude Haiku 5.5 | `medium` |

With effort unset, the script compared `high` against `medium`. Setting the same value on both requests removes that difference. If the test later adds other models, those with no default effort value listed do not support the parameter at all.